**`organization_id`: required argument and where to find its value**

`organization_id` has to appear in each provider block of the Anthropic Terraform provider that targets the Claude API. Blocks for the cloud platforms are configured with different arguments instead.

```hcl
provider "anthropic" {
  organization_id = "00000000-0000-0000-0000-000000000000"
}
```

Two places show the value: the Organization settings page of the Claude Console (https://platform.claude.com/settings/organization), and the output of the command `ant auth status`.